`.claude/commands/add-registry.md` is a slash command file in the Claude Cookbooks repository, anthropics/claude-cookbooks. Its frontmatter describes it in one line:

```yaml
description: Add a new notebook to registry.yaml
```

The body of the file opens with the task it gives Claude: "Add a new entry to `registry.yaml` for the notebook specified in the prompt above." The notebook to register therefore comes from the user's prompt, and the result is one new entry in `registry.yaml`.